# On-call runbook: rolling back from Claude Sonnet 5.6 to Claude Sonnet 5.5

Applies to Messages API traffic on the Claude API.

## During the rollback

1. **Leave conversation history intact.** Keep sending every turn, including thinking blocks (the blocks that hold reasoning). The API drops the ones that the target model can't read and doesn't bill for them, so no filtering is needed.
2. **Expect some reasoning to be unavailable.** Reasoning from Claude Sonnet 5.6 carries over only to Claude Opus 5.6, so it doesn't reach Claude Sonnet 5.5.
3. **Don't count on extra headroom.** Both models draw on shared rate limits, including custom ones.
4. **Keep checking tool-derived values.** If the agent uses context editing with `clear_tool_uses_20250919`, which clears old tool results, Claude Sonnet 5.5 gets a warning before a clear and Claude Sonnet 5.6 gets none. Repeated fetches on Claude Sonnet 5.6 can come from that difference. Rolling back doesn't remove the risk of invented data, because both models can make up cleared values. Confirm that the agent retains the results it needs.

## Rolling forward again

1. **Return in stages.** Claude Sonnet 5.6 has its own ramp limit despite the shared rate limits, so bring heavy traffic back gradually.
2. **Resume with full history.** Claude Sonnet 5.6 reads its own earlier blocks again, and reasoning from Claude Sonnet 5.5 carries over to it.
3. **Compare token usage.** The two models use the same tokenizer, but the API can add a different token count for the system prompt and tools. Measure several whole requests on each model before treating a usage difference as a fault.